**Q: Developer settings vs. admin console vs. deployed policy: which wins in Claude Code?**

For a Claude Desktop third-party (3P) organization that manages Claude Code from the Enterprise Admin Console, the three sources rank like this, lowest priority first:

1. The developer's own settings files.
2. The Enterprise Admin Console settings, which arrive when the developer signs in to the organization. The developer's own files can't override them.
3. The computer's Claude Code managed settings, meaning settings an administrator deploys to the machine, such as a `managed-settings.json` file.

The top level has a strong effect. When a computer has Claude Code managed settings that don't name the organization, Claude Code in the terminal and in VS Code ignores the console entirely.